SEP-3392, titled "Extension Lifecycle", is a Model Context Protocol (MCP) proposal of the Process type. Peter Alexander wrote and sponsored it, it was created on 2026-09-25, and its pull request is #3392 in the `modelcontextprotocol/modelcontextprotocol` repository. Its status is Final, so the text is preserved as a historical record of the design as it was accepted. Protocol changes made after finalization do not appear in it. For authoritative requirements, an implementer should read the current MCP specification and its changelog.